**`display_name` in Create Skill**

`display_name` is an optional form-data parameter, typed string or null, of the Claude API's beta Create Skill endpoint (`POST /v1/skills`). It gives the Skill a human-readable label on a single line, with a maximum of 255 characters. The label is not unique, so two Skills can carry the same one. When the parameter is omitted at creation, the value is derived from the `name` in the frontmatter of the Skill's `SKILL.md` file, which means that every Skill has a `display_name`.